ZDR, or zero data retention, lists Claude's mid-conversation system messages as eligible, with restrictions that apply to Covered Models. A mid-conversation system message is a `role: "system"` entry appended partway through `messages` to add an instruction. It is a request-shape capability of the Messages API: the message flows through the standard inference path, and nothing is stored server-side after the response is returned.